**Failed calls versus a failed MCP Inspector load run**

Many failing calls do not by themselves make an MCP Inspector load test fail. A run that completes with no threshold configured exits `0` at any error rate, and the numbers are read from its summary. Naming a tool that the server lacks is handled differently: a single lookup ahead of the timed window catches it, so no all-errors report is produced and the process exits `5`.